**When retrying a flagged message read doesn't help**

You have retried a Safety Cases API read of a flagged message several times, and the same server error returns. Does the workspace have a customer-managed key? If so, inspect it. Are you on Claude Platform on AWS? Then consider whether the message is older than the workspace's use of its safety data bucket, because such a message can keep failing this way. A message that stays unreadable calls for a different method of investigation. The status code in this situation is 503.